**Q: I'm rolling out a new beta header to live conversations. Headers are irrelevant to preserved thinking, aren't they?**

Mostly, with one exception worth checking first. The Claude API's prefix check, which confirms that the conversation before a replayed `thinking` block is unchanged, does not compare request headers. Adding or dropping one is normally harmless to earlier thinking.

The exception is a beta that causes the API to inject a tool on the server side, as with code execution or the web-search fallback. The tool set is something the check does compare, and such a beta alters it even though your JSON body is identical to before. So ask what the header does: if it makes the API add a tool, switching it on or off mid-conversation is a tool change.